Over a weekend, Walter has been feeding his grant proposal to Claude one paragraph at a time, asking for a polish on each. The proposal has fourteen paragraphs, so the job takes fourteen messages, and he worries about reaching his plan's limit before the deadline.

Splitting the text is the inefficient part. For editing work in the Claude apps, the best practice is to send the whole piece in a single message instead of breaking it up. One request replaces a long string of small ones, which makes better use of the messages that his Claude plan allows.

Walter pastes the full proposal into one message, says that the readers are a foundation's review committee, and asks for tighter sentences and consistent terms throughout. He rereads the message for clarity and completeness before sending it, which reduces the need for follow-ups.